**Would a different beta fix this Foundry error?**

*Calling Claude on Microsoft Foundry, I get the message below. I assume I've got an old beta version, so which one do I send?*

```text
The `fallbacks` parameter is not supported for Azure AI Foundry requests.
```

Changing the beta won't help, because the platform is the cause. "Azure AI Foundry" in this 400 `invalid_request_error` is another name for Microsoft Foundry, and server-side fallback, where the API retries a refused request on another model, is not available there. The feature is in beta on the Claude API and on Claude Models on Google Cloud (Anthropic managed). For Foundry traffic, drop `fallbacks` from the request and handle refusals with client-side fallback or your own retry.